A chemistry tutoring app on Claude Sonnet 5.5 holds long conversations. Small talk should be cheap, hard problems deserve more work, and the developer doesn't want to lose cached context when switching. His first attempt at switching midway gets a 400 error.

On supported platforms, Claude Sonnet 5.5 can change effort (how many tokens Claude spends) mid-conversation through a per-message `output_config`, set with a `system` message in `messages`. This keeps the prompt cache, while changing the request's top-level `output_config.effort` can invalidate all or part of it.

His requests also send `thinking: {"type": "between_tools"}`, the mode for responding without thinking first. In that mode effort is fixed for the conversation, and a per-message `output_config.effort` at a different level returns a 400 error. To vary effort turn by turn, he needs adaptive thinking, which is the default on Claude Sonnet 5.5.